**Q: Is there a way to hook Claude up to Intralinks data rooms?**

Yes. The Claude marketplace carries a listing called Intralinks DealCentre AI, at claude.com/marketplace/plugins/intralinks-dealcentre-ai. Its tagline is "AI-powered access to DealCentre AI data rooms for M&A due diligence," where M&A means mergers and acquisitions. The listing is for an MCP (Model Context Protocol) server, a connector that gives Claude a set of tools to call, and this one connects Claude directly to a user's deals on Intralinks' DealCentre AI platform. Once connected, Claude can do things such as list deal records, search a data room's folder structure and answer questions from the deal's own documents.